# Training on Customer Data in Vendor AI Terms

The `vendor-ai-review` skill belongs to the `ai-governance-legal` plugin in Anthropic's claude-for-legal GitHub repository. It reviews a vendor's AI terms from the side of the deployer or buyer. Among all the terms it covers, the skill singles out the training-on-data clause, which governs whether API inputs can be used to train or improve models. It calls this clause the one most people miss, and almost always the most important term for any company with confidential or sensitive data.

By the skill's account, vendors have historically varied widely on the question. Some permit training by default, others prohibit it, and many have changed their position over time. Claude is therefore instructed not to assume any vendor's current stance without reading the specific agreement at hand. The position must be confirmed in writing; reputation and prior experience with the vendor do not count as confirmation.

Two other things can give false comfort. The first is an acceptable use policy (AUP). An AUP lists what the customer can't do and is silent on what the vendor can do, so the skill warns against letting a clean AUP review stand in for reading the data use and liability terms.

The second is a promise made by only one party in a chain of vendors. A SaaS application may be built on a model from a separate provider, with other layers in between. The skill treats each handoff between layers as a flow-down risk, meaning a risk that a commitment was never passed on to the next party. If the SaaS vendor says "we won't train on your data" but the model provider's terms say otherwise, and the SaaS vendor never flowed the commitment down, the skill says that the promise means nothing.